How does a report generated during a Claude Managed Agents session reach your own machine? Your TypeScript code lists the session's files with `client.beta.files.list` and then fetches the report with `client.beta.files.download`, both beta methods of the Files API. What this flow collects are the files that the agent wrote to the session's output directory, which is `/mnt/session/outputs/`.